An FP&A analyst at a software company has joined a team that never wrote down how big a swing must be before someone explains it. He asks what Claude would assume in that case, and whether he can override it.

The variance-commentary skill, part of the month-end-closer plugin in Anthropic's anthropics/financial-services repository, tells Claude to use the firm's materiality threshold when one is provided. A materiality threshold is the size of variance at which a line gets flagged for commentary. The default is 5% of the line or a fixed floor, whichever is greater.

The "whichever is greater" rule matters for small accounts: where 5% of a line falls below the floor, the floor applies. On larger lines, where 5% exceeds the floor, the percentage governs. Once his firm settles on its own value, he supplies it and Claude uses that instead.